**When the same correction keeps coming up with Claude Tag**

Having to repeat a correction to Claude Tag usually has a simple cause: someone said it once inside a thread and did not say that it was meant for the channel from then on. Make the scope explicit by tagging Claude with the memory request:

```
@Claude remember for this channel: …
```

Put the correction after the colon, and Claude stores it in the channel's memory, the notes it can use in later threads. The same wording works for a team preference or for the reasoning behind a decision.